Once a quarter, the lead developer of a museum audio-guide app asks a colleague the same thing: is there any way to tell whether a person at Anthropic has looked at what the app sends to Claude? So far the answer has been a shrug.

Claude Platform answers this with Access Transparency, which creates a record whenever someone at Anthropic views an organization's data. Each record is delivered as an `anthropic_access` event in the organization's Activity Feed, which is part of the Compliance API, so the team reads the records programmatically.

The record has boundaries. Access Transparency does not cover every piece of data in an organization, and events appear only for access that falls within its stated coverage. Anthropic's automated safety monitoring, where no person sees the content, produces no `anthropic_access` event.